**Deadline Friday, and I need our Claude extraction pipeline faster. Disabling thinking looks like a one-line win. What's the catch?**

The speedup is likely real: turning thinking off removes the thinking tokens, so it usually shortens the task. It is also the steepest capability trade among the latency levers on the Claude API, and it can cost a large share of quality. A second catch is that some Claude models move their reasoning into the visible reply, so watch output tokens along with seconds. Confirm too that your model allows the change, because some models accept a thinking-off setting at some effort levels and others reject it. Run your eval with thinking on and with it off before Friday, and compare quality, time and output tokens.